When can an updated prompt template finally reach Claude? For Claude API models with preserved thinking (Opus 5.5+, Sonnet 5.5+, Claude Mythos 5.2 and others), a changed `system` value invalidates any earlier reasoning that is replayed with it. The new text therefore waits until the user starts a new conversation or invokes a reset, or until a post-compaction request goes out carrying no thinking blocks. These moments are the deliberate boundaries, and recording them in logs lets anyone investigating a prompt difference see that it was intended.